**Self-test: administering Claude Models on Google Cloud (Anthropic managed)**

Answer each question before reading the line below it.

**1. Which APIs report usage, cost and limits?**
The Usage and Cost Analytics API (beta), the legacy Usage and Cost API (its usage endpoint only), and the Rate Limits API, which reads limits. Spend limits for the organization and for workspaces are in the Claude Console.

**2. How are workspaces managed, and how can activity be attributed to end customers?**
Workspaces are available in the Claude Console and through the Admin API. User profiles provide end-customer attribution.

**3. The Compliance API was off on Monday and turned on Tuesday. Can Monday's activity events be retrieved?**
No. Nothing is recorded while it's off, and the loss is final. The **Compliance API** toggle is at `platform.claude.com/data-controls/compliance` in the Claude Console.

**4. Can HIPAA readiness be limited to one workspace or copied from another Anthropic organization?**
Neither is possible. It applies organization-wide, doesn't carry over, and is permanent once enabled. Check the feature eligibility table and what HIPAA readiness does not cover first.

**5. Negotiated pricing took effect an hour ago and no HIPAA compliance card is visible. Is something broken?**
Not necessarily, because the card can take a day or more. If it still doesn't appear, or the organization doesn't meet the requirements, contact your Anthropic account representative or the Anthropic sales team.

**6. Who receives the record when the Business Associate Agreement (BAA) is accepted?**
Anthropic emails the account setup address. Before accepting, you can add one same-domain address, unless the setup address uses a public email provider. When any workspace has a customer-managed encryption key, the email might not be sent, so download the BAA from the card.